**Where is the span for the agent's script?**

*Claude Managed Agents beta, async tools, OpenTelemetry traces. Scripts run, but I see no script span. Is tracing unsupported here?*

Tracing is supported: OpenTelemetry spans work in a Managed Agents session with async tools. A span is one timed unit of work in a trace, and a script simply isn't given one, so the gap you noticed is expected behavior.

What you can look at instead are the turn spans, each covering one period of the `running` status, and the spans of calls that the API runs, which sit under the turn span in which they run. If you planned a dashboard that reads script duration from a dedicated script span, that span won't be there to query.